A museum is moving its collection records to a new database with an unattended agent on the Claude API. The logs show a few sentences before each tool call ("Next I'll look up the donor record"). No one reads them, and the job runs for hours.

Where nobody reads the text an agent writes between tool calls, an instruction not to write it is a latency candidate to test. Output tokens are written one at a time, so skipped commentary comes off the time to finish:

```
Do not write commentary between tool calls.
```

Treat it as an experiment. It can cost quality, because commentary can help keep the model on track on long tasks, and this migration is one. Compare both versions on the eval, the agent's quality test set. Check the target model's behavior first: on models that write progress updates, those notes come back as thinking blocks.